Late on a Friday, Omar, the on-call operations engineer at a startup, gets a message from a new hire asking about their invitation to the company's Anthropic organization. Omar has the invitation's identifier and a terminal, and he does not want to write a program for a single lookup.

One curl command against the Claude API's Get Invite endpoint is enough. The endpoint retrieves an organization invite by ID, and the request authenticates with a bearer token in the `Authorization` header:

```bash
curl https://api.anthropic.com/v1/organizations/invites/$INVITE_ID \
    -H 'anthropic-version: 2026-10-21' \
    -H "Authorization: Bearer $ANTHROPIC_API_KEY"
```

Omar sets `INVITE_ID` to the invite's ID and `ANTHROPIC_API_KEY` to his key. The word `Bearer` comes before the key in the header value. A 200 response carries the invite as JSON.